# Troubleshooting the MCP Inspector CLI

These entries cover `mcp-inspector --cli`, the command-line client for testing Model Context Protocol (MCP) servers.

**The run exits with `1` and lists other method names.**
A method-specific flag was given to a method that does not take it. Flags such as `--tool-name`, `--uri`, `--cursor`, `--event-name` and `--log-level` belong to particular methods, and the usage error names them. This command fails, where silently dropping the flag would have returned the first page every time:

```bash
mcp-inspector --cli node build/index.js --cursor abc --method tools/list
```

Remove the flag or switch to a method named in the error.

**A warning on stderr says a flag "was passed to the server".**
With an ad-hoc stdio target (a server command typed directly on the command line), any flag the CLI does not define goes on to that command. When it resembles a mistyped Inspector option, the CLI prints a hint:

```
warning: --tool-agr was passed to the server; did you mean --tool-arg?
```

The run still proceeds, so correct the spelling and run it again.

**`MCP_CATALOG_PATH` is exported but seems to be ignored.**
The variable names the default catalog, a file of named servers, only when the run has no ad-hoc target and no `--config` file. That behavior is intended: it lets a shell that exports the variable keep running one-off and `--config` commands.

**`logging/tail` or `events/stream` is rejected.**
Stream-only and session-only methods cannot run in this client. Each invocation ends when its process exits, and an exited process cannot hold a stream open.